**`stop_reason.kind()` as the loop's exit test (Managed Agents, Rust SDK)**

`idle.stop_reason.kind()` decides whether a `SessionStatusIdle` event ends a Claude Managed Agents (beta) loop. With `"requires_action"` the loop keeps reading, and with any other value it breaks. `SessionStatusTerminated` always ends it. `SessionError` does not: the client logs `event.error` and continues, because a session that gives up sends an idle or terminated event after the error.

```rust
// Event = BetaManagedAgentsStreamSessionEvents
Event::SessionError(event) => eprintln!("Session error: {:?}", event.error),
Event::SessionStatusIdle(idle) => {
    if idle.stop_reason.kind() != "requires_action" {
        break;
    }
}
Event::SessionStatusTerminated(_) => break,
```